**Remote Control sessions in Claude Code**

Remote Control connects the web interface to a Claude Code process running on the user's local machine. Unlike a cloud session, it involves no cloud virtual machines (VMs) or sandboxing, and all code execution and file access stay local. Session traffic travels through the Anthropic API over TLS. The session transcript does leave the machine: while the connection is active, it is stored on Anthropic servers so that the conversation syncs across devices.